**Same plugin set in user, project, and local settings. Which one wins in Claude Code?**

Local wins. Claude Code resolves a plugin that's set at several install scopes in this order: the local setting overrides the project setting, and the project setting overrides the user setting. In file terms, `.claude/settings.local.json` (you, in this repository only) beats `.claude/settings.json` (everyone in the repository), which in turn beats `~/.claude/settings.json` (you, in every project on the machine). So if your user settings and the repository's committed settings disagree about a plugin, the repository's choice applies there, and your own local setting for that repository takes priority over both.